A permission change made through the Python Agent SDK can be aimed at one of four places, written `"userSettings"`, `"projectSettings"`, `"localSettings"` and `"session"`. For instance, a Bash permission prompt can include a suggested update aimed at `"localSettings"`, and returning that suggestion in `updated_permissions` writes the rule to `.claude/settings.local.json`, where it persists across sessions. The target is stored in the `destination` field of `PermissionUpdate`, which is `None` when no value is given.

```python
update = PermissionUpdate(
    type="setMode",
    mode="acceptEdits",
    destination="session",
)
```